Two classes in a webhook-debugging console, `ParseJSON` and `MyJSONParser`, are exposed to Claude as callable functions. The developer's routing table guesses names like `parse_j_s_o_n`, on the assumption that every capital letter starts a new word, and the lookups miss.

The Anthropic Java SDK derives each tool name from the class's simple name, lowercases every letter, and adds an underscore before an uppercase letter in only two cases:

* The uppercase letter follows a lowercase letter. In `ParseJSON`, the `J` comes after `e`, which gives `parse_json`.
* The uppercase letter follows another uppercase letter and precedes a lowercase one. In `MyJSONParser`, the `P` sits between `N` and `a`, which gives `my_json_parser`.

Everywhere else no underscore is added, so an acronym stays together as one word. These converted names are what `toolUseBlock.name()` returns for Claude's tool calls. To pick a name directly, annotate the class with `@JsonTypeName`.